A QA analyst on Windows updates to Claude Code 2.1.232 and finds that auto mode keeps stopping to ask for manual approval. The trigger is an ordinary Bash command of this shape:

```bash
cd <dir> && <command> > file
```

This was a regression in 2.1.232, and Claude Code 2.1.233 fixed it on Windows, so updating is the answer.

Version 2.1.233 also rolled back two Bash permission changes that 2.1.232 had introduced: one for Cygwin-style symlinks on Windows and one for input redirections (`< file`). Anthropic's changelog entry for 2.1.233 said that a narrower version would return in a later release.